**I keep opening a second terminal to see what Claude changed. Can I review edits from inside Claude Code?**

Run `/diff`. It shows the changes in your working tree, which means the edits Claude has made so far together with anything else you haven't committed. The form it takes depends on the active renderer. In fullscreen rendering you get the diff panel, which sits beside the conversation, remains open, and updates as you continue working. The panel needs a git repository, a terminal at least 110 columns wide, and Claude Code v2.1.287 or later. In the classic renderer you get the diff dialog, which appears above the prompt and which you close when you finish reading.